A prompt like "build me an inventory tracker for my bakery" becomes a working app with proper data models and user flows on Base44. The builder can then refine and debug it through conversation, get a polished interface and modular code that properly uses hooks, context and providers, and receive help with meta-tasks, meaning work such as writing product requirements or breaking down complex features. Anthropic's case study attributes these capabilities to Claude, with Claude Sonnet selected as Base44's default.